No state rule that Claude implements ships until people have signed off on it. Engineers and local program staff interpret each requirement and check every rule against the state's own guidance, and the content expertise and state agency relationships remain theirs. The rules in question are the eligibility logic, reporting formats and consent language that each adopting state brings. Anthropic's case study describes this arrangement for FreshTrak, the food pantry platform of Mid-Ohio Food Collective.